A message thread changes how much work the Claude Messages API repeats on each turn. This beta feature keeps the conversation on the server briefly, so most of the uploading, validating and tokenizing applies to the newest turn alone. Without a thread, all three steps run over the entire conversation on every request. Two effects follow from using one: request bodies get smaller, and time to first token stays lower and steadier while the history keeps growing.